**Q: My host has `ANTHROPIC_ENVIRONMENT_KEY` and `ANTHROPIC_ENVIRONMENT_ID` exported. What Python turns those into a stream of sessions to launch?**

Read both values, authenticate the client with the key, and iterate over the Claude Managed Agents (beta) poller:

```python
environment_key = os.environ["ANTHROPIC_ENVIRONMENT_KEY"]
environment_id = os.environ["ANTHROPIC_ENVIRONMENT_ID"]
async with AsyncAnthropic(auth_token=environment_key) as client:
    async for work in client.beta.environments.work.poller(
        environment_id=environment_id,
        environment_key=environment_key,
        auto_stop=False,
    ):
        await launch_container(work)
```

`launch_container` is your own function that starts one sandbox for the claimed session. The key appears twice here, as `auth_token` and as `environment_key`, but it is never forwarded into the sandbox, because it gives access to every session in the environment. Forward the work item's secret instead. Setting `auto_stop=False` leaves the stop call to the launched sandbox.